**Q: What tickets are in the queue for the agent-sdk-workshop support agent?**

The customer-support breakout in Anthropic's agent-sdk-workshop has four open tickets, and each one represents a different support archetype:

- **T-1047** is a known issue with a documented workaround, so the agent should be able to resolve it.
- **T-1048** is an Enterprise SSO (single sign-on) problem. It is probably a common misconfiguration, but the customer involved is a churn risk.
- **T-1049** is a simple self-serve question that should take 30 seconds.
- **T-1050** is an angry billing complaint that looks like a duplicate charge but might not be one.

Together they test whether the tier-1 agent knows when to resolve a ticket and when to escalate it.